**Q: One of my teammates already has connectors set up in their claude.ai account. As the admin, do I need to add those to Claude Tag so Claude can use them when that teammate asks for something in Slack?**

You don't. These are personal connectors, meaning a member's own claude.ai connectors, and after launch Claude Tag can use them for that member's requests in a Slack channel. Nothing has to be connected in admin settings for this route. The member approves that use themselves.

Keep the scope in mind: a personal connector serves the requests of the member who owns it. Personal connectors are one of two ways Claude Tag reaches other tools; the second is access you give Claude itself on the Claude Tag admin page.